Two tickets reach an internal tools team. Wen can't finish signing in from his terminal. Alba signs in without trouble, but her model requests fail. The team wants to escalate both with the right evidence.

Both developers use Claude Code through Claude apps gateway, and each problem needs different material. For Wen's login issue, he runs this command and reproduces the problem:

```bash
claude --debug-file ./claude-debug.txt
```

The report includes that file plus the gateway's audit log for the same window. For Alba's inference issue, it includes the model requested, the upstreams (model providers) configured on the gateway, and the gateway's audit log for the request. The debug file records hook and MCP server output from the developer's machine, and the audit log records developer identities. The team should review and redact both before posting to a public issue.